**The read-to-creation ratio in Claude Code prompt caching**

The read-to-creation ratio compares `cache_read_input_tokens`, the tokens served from the prompt cache on a turn, with `cache_creation_input_tokens`, the tokens written to it. In Claude Code a high ratio means caching is working well. The warning sign is a creation count that stays high turn after turn. That pattern means something is changing in the prefix, the start of the request that the API matches exactly against content it recently processed.